**Beta header sent, `"titles"` set, no error, no titles either. My Claude Messages API call isn't streamed. Related?**

Yes, that is the cause. Thinking titles (beta status lines that report what Claude is working on as it thinks) need three things together:

1. A streaming request.
2. `thinking.display` set to `"titles"`.
3. The `thinking-display-titles-2026-12-01` beta.

You have the last two. When a request can't get titles, and a non-streaming request is one such case, the API handles `"titles"` as if you had sent `"omitted"`, which explains the quiet result. Switch to streaming, for example with `client.beta.messages.stream` in the Python SDK. A missing beta header behaves differently: that one returns a 400 error.